# The model catalog on Claude Platform on AWS

Claude Platform on AWS is the Claude API reached through an AWS account, with Anthropic operating the stack. Its model identifiers are the same strings that the first-party Claude API uses. A request names `claude-opus-5-6`, for instance, with no Bedrock-style ARN and no `anthropic.` prefix in front.

The available models fall into four families:

| Family | Model IDs |
| --- | --- |
| Claude Fable | `claude-fable-5-2`, `claude-fable-5-1`, `claude-fable-5` |
| Claude Opus | `claude-opus-5-6`, `claude-opus-5-5`, `claude-opus-5`, `claude-opus-4-8`, `claude-opus-4-7`, `claude-opus-4-6`, `claude-opus-4-5` (deprecated) |
| Claude Sonnet | `claude-sonnet-5-6`, `claude-sonnet-5-5`, `claude-sonnet-5`, `claude-sonnet-4-6` |
| Claude Haiku | `claude-haiku-5-5`, `claude-haiku-4-5` |

Three properties of this catalog track the first-party API. A new model typically appears on Claude Platform on AWS on the day it launches there. Deprecation and retirement dates come from the first-party lifecycle schedule, so one calendar covers both platforms. Context-window sizes are identical model for model, which means a prompt sized for a model on the first-party API has the same limit through AWS.

Features follow a similar pattern, and the reason is that one company runs both platforms. Claude Platform on AWS calls Claude API endpoints directly and has full feature parity with the first-party API, except for its listed feature limitations. Most new features and beta headers become available with no separate integration step. To use a beta feature, a request carries the standard `anthropic-beta` header, exactly as it would on the first-party Claude API.